**Q: Honestly, I'm a bit nervous. If I connect my email to Claude Cowork, is it going to start firing off messages or deleting things without telling me?**

Claude Cowork is set up so that you stay in control, in three ways. Before Claude starts on a task, it shows you its plan. By default, it asks before taking actions that matter, namely things like sending, deleting and sharing, so under the default behavior an outgoing email waits for your go-ahead. And you can steer at any point while the work is underway, so if the task is heading somewhere you didn't intend, you can redirect it.